**Q: Does every route on Claude Models on Google Cloud (Anthropic managed) need a workspace ID?**

No. Two groups of routes on this platform, the Anthropic-operated Claude API reached through a Google Cloud project, work without the workspace ID (the Anthropic identifier beginning `wrkspc_`):

- Organization-level routes, meaning paths that start with `/v1/organizations/`
- User profile routes, at `/v1/user_profiles`

That exemption belongs to the routes. The beta SDK clients have their own rule: they raise an error when they have neither a workspace ID (`ANTHROPIC_GOOGLE_CLOUD_WORKSPACE_ID`) nor a base URL (`ANTHROPIC_GOOGLE_CLOUD_BASE_URL`). Also keep in mind that most of the Admin API is not offered on this platform.